**I'm new to the Claude phone app. How do I start a chat that doesn't use memory, and why is the switch stuck in my current chat?**

The switch locks as soon as you send the first message. It remains visible in the "+" menu (under "More" in some versions) so you can check how a chat is set, but it can't be changed for that chat.

To begin a chat without memory, use the latest version of Claude Mobile. Start a new chat and tap "+" beside the message box. Turn off the "Memory" switch, tapping "More" first if you can't see it, then close the sheet. Now send your first message, and Claude won't use or save memory in that conversation.